**Q: A teammate forwarded me a 400 that mentions both "adaptive mode" and `budget_tokens`. We never sent a budget. What did we do wrong? The model is Claude Mythos Preview.**

You sent `"thinking": {"type": "disabled"}`, which Claude Mythos Preview rejects. The Claude API returns a 400 `invalid_request_error` with this message:

```text
"thinking.type.disabled" is not supported for this model. Thinking defaults to adaptive mode when not specified; use "thinking.type.enabled" with "budget_tokens" for extended thinking.
```

Only the first sentence describes your mistake. The rest lists what the model does support: adaptive thinking, which you get by not specifying `thinking`, and extended thinking, which uses the `"enabled"` type together with `budget_tokens`. Since Claude Mythos Preview always thinks, the fix when you wanted less thinking is to omit `thinking` and lower effort.